**While chasing a failed request, I ran `doctor` on our Docker Compose Claude Enterprise MCP tunnel and it passed. Can I skip ahead?**

Not straight away. The `doctor` command is described in the troubleshooting case "The tunnel client never connects," and you should follow the case for whatever result you get, even a pass. That is how you check the tunnel client's connection to Anthropic on Docker Compose. On Helm, the equivalent step is confirming that each pod is Ready, a state that takes at least one connection. On a research preview tunnel in claude.ai, this step applies only from release 3.0.0.